`platform.claude.com/data-controls/retention` is the address of the Claude Console's Data retention page, which handles two parts of Enterprise Frontier Safeguards (EFS, beta) setup on Claude Platform on AWS. With **Organization** selected at the top, the page lets you add cloud resources: your bucket and, if you want one, your encryption key. After switching the selection to a workspace, you pick the **Enterprise Frontier Safeguards** card, choose your storage, and optionally add your key. All of those workspace choices go into a single save at the end.